A warning appears under the **Environment** field: the environment blocks MCP servers. The developer of a solar installer's quoting agent spots a checkbox named **Allow MCP servers** in the environment settings and is tempted to tick it.

The recommended fix is narrower. His agent, being created in a Claude Managed Agents session in the Claude Console, reaches a private server through an MCP tunnel, which is in research preview on Claude Platform. He clicks **Edit environment**, which opens the environment in a new browser tab. Under **Networking**, he adds the host from the MCP server card's **Resolves to** line, such as `wiki.abcd1234.tunnel.anthropic.com`, to **Allowed hosts**.

**Allow MCP servers** stays unchecked. He clicks **Save** and returns to the tab with the dialog box. An environment that shows no warning needs no such edit.